In a text adventure game, an agent voices a friendly innkeeper until the player reaches the castle, where it should speak as a suspicious guard. The developer has been starting a new session at each scene change and losing the conversation so far.

The `system.message` event in Claude Managed Agents (beta) is meant for updated system-level guidance mid-session. Typical uses are a different persona, revised constraints, or context fetched at runtime. The character switch is the persona case. A new rule about which clues to withhold would be a revised constraint, and the player's inventory loaded from a database would be runtime context.

On a model that supports mid-conversation system messages, send this with the Python SDK:

```python
client.beta.sessions.events.send(
    session.id,
    events=[
        {
            "type": "system.message",
            "content": [
                {"type": "text", "text": "Speak as the suspicious castle guard now."},
            ],
        },
    ],
)
```

The guidance covers the accompanying turn and all later ones.